**Approving Managed Agents tool calls from a terminal**

You can allow or deny a paused tool call by hand instead of writing code that sends `user.tool_confirmation` events. Claude Managed Agents, which is in beta, pauses a call under the `always_ask` policy, or under `auto` when the server makes no determination. To see that waiting call in your terminal and have your choice submitted as the confirmation event, connect to the session with `ant beta:sessions connect`.